**Got `Connection test passed, but a second test failed.` on our GitHub Enterprise Server connection for Claude Code. The first one passed, so the firewall can't be the problem, right?**

The firewall can still be the cause. The second test connects to your GitHub Enterprise Server (GHES) instance the way Anthropic-hosted cloud sessions do, and it can use different addresses than the first test. A firewall that admits only some of Anthropic's addresses may therefore pass one test and block the other. If your instance sits behind a firewall, allow all of Anthropic's outbound IP addresses. Then run the check again: go to **Organization settings > Git providers**, open the connection's **More options** menu, and choose **Test connection**. GHES connections are available to organizations on Team and Enterprise plans.